For months, the maintainer of a library-catalog assistant has applied each small update to its .NET dependencies, expecting the app to reach the newest revision of the Claude API along the way. It hasn't, and she is now looking for a switch to flip.

In the Anthropic C# SDK, the API version is tied to the package's major version, the first number in its version string. Every request to the Claude API uses an API version, and the SDK's requests use the one that was current when its major version was released. Minor and patch updates stay within the same major version, so they leave the API version where it was.

To move, she upgrades the `Anthropic` NuGet package to a new major version. For API version `2026-10-21`, the first SDK version to use it is 13.0.0, and the guide "Migrating to API version 2026-10-21" explains how to upgrade.